The arithmetic on a whiteboard at a furniture marketplace reads 620 × 2. There are 620 seller listings to verify against photos and spec sheets, and the plan gives each listing one agent plus a second agent to review the result.

That total is a problem. A dynamic workflow run in Claude Managed Agents (beta), where the agent writes a workflow that fans out to many agents, has a limit of 1,000. Reviewing every item adds about one more agent per item, which brings this plan to roughly 1,240. When a job with reviews could go over the limit, each agent should take several items instead of one. The `system` prompt can say so:

```text
In a run, give each agent five listings. Then have a second agent review every listing in each group, not only the flagged ones, and look for what the first one missed.
```

Every listing is still reviewed, with about 250 agents in all.